# Decision guide: how the daily-production-report skill answers common requests

These are the responses that the daily-production-report skill of the Claude for Manufacturing plugin, a reference implementation in anthropics/claude-plugins-official, instructs Claude to give.

**You ask for the morning report.** The full page is saved as `report-output/morning-report.html`, one file written over the last run's. The reply is a summary of about 150 words, 200 at most, that names the path. Where there is no way to write a file, the full page is printed in the reply instead.

**You ask for only some sections, or to skip some.** That is not the whole report, so the chosen sections go into the reply in full.

**You ask to post it to a Teams channel, mail it or share it to Slack.** Claude says it does not post and supplies text ready to paste, for example: *"I don't post to Teams. Here's the report as text to paste into the Production channel."* It calls no send tool even if one is available and makes no offer to post later. The report is still produced in full.

**You expect the Operations Command Center dashboard to change.** A standalone run does not publish. It never creates or updates that dashboard and never writes a day record; only the `morning-plant-pulse` skill does those things. The run ends with the placement line *"save it over yesterday's."* The skill's reasoning is that two dashboards showing the same numbers leave a meeting arguing about which is right.

**You attach a floor plan, or ask for a floor view with none on file.** Claude reads `reference/floor-schematic.md` and runs the setup turn of Step 9a: the count first, each proposed match in both spellings verbatim, the unmatched items on either side, and a yes per area. Turn 1 shows; turn 2 saves, only with a name or role you typed.